Owen tidies up a configuration and deletes the lines holding an old label and notes on his team's organization webhook. After applying, the old text is still on the endpoint, and he can't see why.

The `anthropic_beta_organization_webhook` resource in the Anthropic Terraform provider has two optional string arguments for this: `name`, a short label, and `description`, notes about the endpoint. Taking either one out of the configuration leaves its current value in place. To actually erase it, Owen has to set it to an empty string:

```terraform
resource "anthropic_beta_organization_webhook" "team" {
  enabled_events = ["user_profile.enforcement_action_opened"]
  url            = "https://example.com/anthropic-webhooks"
  name           = ""
  description    = ""
}
```